`whsec_` is the prefix of the signing secret issued for a Claude Managed Agents webhook endpoint. The secret is 32 bytes, and it is what signature verification of Anthropic's HMAC-signed deliveries relies on. The Console displays it a single time, at creation, so store it at that moment rather than planning to come back and read it later.